**The Set up programmatic access option**

**Set up programmatic access** is an option in the Claude Console, turned on while creating an MCP tunnel for Claude Platform (research preview). It lets the tunnel's setup component authenticate through Workload Identity Federation. When the setup component is going to create the tunnel itself, the federation rule is instead created directly on the Console's Workload identity page at `platform.claude.com/keys/workload-identity`. In both cases, record the federation rule ID, which starts with `fdrl_`, and the organization ID.